**Q: My understanding is that claims stays a separate agent in the single-agent-loop-kit support-desk example. Correct?**

A: Correct. The plan from the `as-tool` run, audited 2026-10-09, gave the claims subagent the verdict `keep` with high confidence. In the example, an outside insurer runs that agent and requires the claim record to be the customer's own conversation with it, so the multi-turn handoff remains. The plan lists the `handoff_to_claims` tool and `ClaimsSession` as staying while the glue around other subagents goes away. It also marks the claims prompt, `claims.md`, as "Not ours to edit", since it is Harbor Mutual's prompt.